Picture a chat service that should get live answers from Claude Platform on AWS while batch processing stays off limits. Assuming it signs with SigV4, a policy with `"Version": "2012-10-17"` and four statements does the job. One allows the `aws-external-anthropic` actions `CreateInference`, `CountTokens`, `GetModel`, `ListModels` and `GetWorkspace` on `arn:aws:aws-external-anthropic:*:*:workspace/*`. Another allows `ListWorkspaces` and `sts:TagGetWebIdentityToken` on `"*"`. A third allows `sts:GetWebIdentityToken` on `"*"` under conditions on the token audience and the calling gateway. The last denies `CreateBatchInference`, `GetBatchInference` and `ListBatchInferences` on `"*"`. Anthropic calls this example the "deny batch inference" policy.